**What you supply: a responsibility map for three Claude Platform features**

Several Claude features rely on something that your organization provides. The table separates the two sides.

| Feature | What the feature does | What you provide |
| :-- | :-- | :-- |
| Enterprise Frontier Safeguards (Messages API) | Zero Data Retention, with automated safety monitoring that flags cases | Storage and a review team |
| Memory tool with its SDK helpers (Messages API) | The tool's interface and tool-use loop | The storage |
| Search results | Citable content blocks | The results, each with a source and title |

**Enterprise Frontier Safeguards** is open to eligible organizations that use Claude's most capable models. Sealed Safety Data, meaning the encrypted copies of your prompts and responses, is written to storage that you own. Review is yours as well, because Anthropic Human Review is always off. Your tools can work through the Safety Cases API to list Safety Cases, read their flagged messages and send your team's response. Extending the safeguards to customer traffic requires an approved company and eligible customers.

**The memory tool** lets Claude keep information from one conversation to another, writing to and reading from a directory of memory files. With the SDK's memory tool helpers in place, your code handles only where those files are kept.

**Search results** are content blocks filled with your own search results. Claude can then cite your material in the same way it cites results from web search. The tool search tool searches something else: Claude uses it on your tool catalog, loading just the tool definitions that it needs.